Removing a Claude Tag Slack channel takes `DELETE /v1/organizations/claude_tag/slack_channels/{id}`. The result type is spelled `BetaClaudeTagDeletedSlackChannel`, with `Deleted` placed after `ClaudeTag`. Listing the channels takes `GET /v1/organizations/claude_tag/slack_channels` and gives a `Page<BetaClaudeTagSlackChannel>`. Rust programs built on the Anthropic Rust SDK send these beta requests with `delete(SlackChannelDeleteParams)` and `list(SlackChannelListParams)` on `client.beta().organization().claude_tag().slack_channels()`.

```rust
// params: SlackChannelDeleteParams
client.beta().organization().claude_tag().slack_channels().delete(params).await
// returns BetaClaudeTagDeletedSlackChannel
```